Drafting a newsletter or a promotion, mapping a welcome, abandoned cart or win-back flow, and sorting subscribers into groups by how they behave are all jobs handled by skills in one Claude marketplace plugin. That plugin comes from Poptin and is called Email Marketing Skills - Automations.app. An online store, for example, could use it to map the emails that follow an abandoned cart.